`mcp_server_url` keys all three MCP credential types that a vault (an end user's credential collection) can hold in Claude Managed Agents (beta). Once the agent connects to a server at that URL during a session, the token is injected automatically.

- `mcp_oauth` is for servers that use OAuth 2.0.
- `static_bearer` is for servers that accept a fixed token.
- `wag`, workload authorization grants, involves storing no token, and the agent calls an OAuth-protected server as itself instead of as a user.